**Q: I'm rebuilding our artifact folder tree from Compliance API events. How do I get the "from" and "to" of a move, and does a missing "from" mean it was at the top level?**

A `claude_artifact_folder_moved` activity from `GET /v1/compliance/activities` has two fields for this, both holding "cfld_..." tagged IDs:

- `parent_claude_artifact_folder_id` is the folder that directly contained the moved folder after the move. It is absent when the folder was left in no other folder.
- `previous_parent_claude_artifact_folder_id` is the folder that directly contained it before the move.

A missing "from" is ambiguous. `previous_parent_claude_artifact_folder_id` is absent when the folder was in no other folder, and also when the earlier location could not be determined. You can't conclude from its absence alone that the folder started outside every other folder.